**Requesting a live preview of an agent's message in Go**

To display an agent's reply while it is still arriving, a Go client of Claude Managed Agents needs the message's deltas, the partial updates behind a live preview. The client asks for them at the moment it opens the session's event stream through the SDK's beta namespace. The delta type to name is `"agent.message"`, and the field that accepts it is `EventDeltas`.

```go
params := anthropic.BetaSessionEventStreamParams{
    EventDeltas: []anthropic.BetaManagedAgentsDeltaType{"agent.message"},
}
stream := client.Beta.Sessions.Events.StreamEvents(ctx, session.ID, params)
defer stream.Close()
```